**October 15, 2026 for Claude Enterprise artifact templates**

October 15, 2026 is the date when three artifact templates become enabled by default for Claude Enterprise organizations: Docs, Slides, and Design. Any of the three can be switched off ahead of that day by an admin who prefers not to offer it, using the Templates list in the organization's Artifacts settings. Team plans already have these starting points enabled by default.